**Q: We've picked our safety committee. How much about it do I actually have to spell out in a protocol that follows the clinical-trial-protocol skill's FDA/NIH template?**

Section 10.1.6, "Safety Oversight", of `FDA-Clinical-Protocol-Template.md` (anthropics/healthcare) asks you to clearly identify the type of safety oversight, along with any known responsibilities for overseeing safety and data integrity in the study. You then describe the composition of the Safety Monitoring Committee (SMC) or Data Safety Monitoring Board (DSMB), the frequency of interim data review, the final data analysis and the method of reviews. Further detail on the DSMB's membership, responsibilities and administration is provided in a separate document, the DSMB Charter.